**Troubleshooting: users cannot reach Claude Enterprise after the seat type migration**

Anthropic is replacing the Standard and Premium seats of Claude Enterprise with a single Claude Enterprise seat, with usage billed at API sticker price. Users may be unable to access Claude while the migration is running. If access is still missing after it completes, the pattern of who is locked out points to the cause.

*Symptom: every account is locked out.* Check the organization-level spend limit first, in Organization settings → Usage. All accounts lose access to Claude Enterprise once that limit is hit. A generous group or individual limit does not help, because limits cascade and no user can exceed the organization level. A limit originally set on usage credits carries over and now counts all consumption, and a $0 limit blocks all access. Anthropic recommends setting limits at the organization, group and individual levels, with particular care for the organization figure.

*Symptom: only the members of one group are locked out.* In an organization that provisions users through SCIM from its identity provider (IdP), look for a renamed group. When the name in the IdP no longer matches what is configured in Claude.ai, that group's members lose access to the organization until the group mappings are updated. A renamed group must be re-synced at Organization settings → Organization and access → User provisioning → SCIM directory sync → Sync. A group spend limit is also worth checking, since it stays in place and now applies to all usage.

*Not caused by the migration: single sign-on.* SSO configuration and domain verification are org-level settings, and the change from Standard and Premium to Claude Enterprise seats leaves them completely unaffected.